"Where do the agent's saved notes end up, and do its edits stay stuck on our side?" A backend programmer at a small game studio asks this while wiring up Claude Managed Agents. His team writes in Go and hosts its own sandbox for agent sessions.

Anthropic's changelog entry of August 19, 2026 answers both parts. When a Claude Managed Agents session in a self-hosted sandbox attaches memory stores, the worker downloads each store into the sandbox. The worker also syncs changes back, so edits made to a store inside the sandbox do not remain only there.

Three workers are named as doing this: the Python worker, the TypeScript worker, and the Go worker. The studio's language is on that list. If a session attaches two memory stores, the Go worker downloads both of them into the sandbox.